Claude, Anthropic's AI assistant, lets a person come back to different pieces of a project and pick up right where they left off. From there, the person can build new ideas into something they are proud to share. Claude 101, the course on Claude Academy, describes this as one way to collaborate with Claude on a work project.